**Setting an enrollment target after a failed calculation**

A protocol still needs an enrollment target when `scripts/sample_size_calculator.py` fails. In that case the figure is drawn from the enrollment of similar trials gathered during Step 1 research. Claude must then add a prominent disclaimer making three points: the sample size calculation could not be performed, the target rests on similar trials listed by NCT number, and it requires biostatistician review and validation. The clinical-trial-protocol skill of the anthropics/life-sciences repository calls this method the pattern-based approach.